**How to calibrate effort for a Claude API application**

Effort controls how hard Claude works on a request. These steps follow Anthropic's guidance in "Reducing cost and improving performance with Claude Platform" (September 2026).

1. **Sweep the effort levels.** Measure the application's performance at each level to see its cost-performance tradeoff. The shape of the curve can vary.

2. **Read the curve.** A rising curve means more effort buys results. Anthropic reported that on FrontierCode Diamond, the hardest 50 tasks, Claude Fable 5 went from 11.5% at low effort ($5.35 per task) to 30.9% at max effort ($19.00 per task), about 2.7x the score (+19 points) for about 3.5x the cost. A flat curve on a non-saturated evaluation suggests the task is not bound by thinking compute, and raising effort is not beneficial.

3. **Try a stronger model at lower effort.** It can be cheaper than a weaker model at high effort. On CursorBench 3.2, Claude Fable 5.1 at low effort matched Fable 5 at high effort at a third of the cost. Fable 5.1 did less work per task at low effort, and its prompt-cache reads were priced at $0.25 per million tokens versus $1.00 for Fable 5. Even at Fable 5's prices, it would have cost about 40% less.

4. **Automate the search.** In Claude Code, run:

```
/claude-api hillclimb
```

Given an evaluation, the command searches across models and effort levels. It splits the evaluation into train and test sets, proposes changes aimed at lowering cost while keeping baseline performance, reads failing train cases to steer the search, and scores the final configuration on the held-out test set.